**Could someone paste a filled-in config for clearing old tool results with Claude in Go? I learn faster from real numbers.**

Here is an example for the Anthropic Go SDK. It uses context editing, a Claude API beta, so include `anthropic.AnthropicBetaContextManagement2025_06_27` in `Betas` on `anthropic.BetaMessageNewParams` and call `client.Beta.Messages.New`.

```go
ContextManagement: anthropic.BetaContextManagementConfigParam{
    Edits: []anthropic.BetaContextManagementConfigEditUnionParam{
        {OfClearToolUses20250919: &anthropic.BetaClearToolUses20250919EditParam{
            Trigger:      anthropic.BetaClearToolUses20250919EditTriggerUnionParam{OfInputTokens: &anthropic.BetaInputTokensTriggerParam{Value: 30000}},
            Keep:         anthropic.BetaToolUsesKeepParam{Value: 3},
            ClearAtLeast: anthropic.BetaInputTokensClearAtLeastParam{Value: 5000},
        }},
    },
},
```

The three values use different units. `Trigger` is 30000 input tokens, `Keep` is 3 tool uses, and `ClearAtLeast` is 5000 input tokens. Only `Trigger` is a union, which is why it needs the `OfInputTokens` pointer while the other two fields are plain structs.